SDK workers, the workers that you build with the official SDK, treat tool calls differently depending on the SDK version. On the latest version, the worker holds a call that needs approval until it is approved, and it never runs a call that a policy denies. On an earlier version, every call executes the moment it arrives, whatever approval it needs and whatever a policy says. For production use with a self-hosted Claude Managed Agents server, build on the latest version.